**Q: "App Attest" shows up among Claude Platform's authentication options. What is it for, and does it fit my web app or my server?**

App Attest is the method for iOS and macOS apps. After you register the app, it can call Claude straight from the device, using a short-lived access token for one workspace in your organization, with no key to create, copy, or rotate. It reaches Messages and token counting in that workspace. Your other two cases use different approaches. A server uses Workload Identity Federation if it has an identity provider, or a Developer API key if it doesn't. A web app should call the Claude API from its own back end.